A job-ad writing tool is moving its bulk rewrite feature from direct `/v1/messages` calls to Claude Managed Agents. While updating the team wiki, the developer copies the old feature's line about exported traces onto the new feature's page unchanged.

That line should not be copied. In OpenTelemetry API tracing on Claude Platform, a span, the record of a model request or a tool use that the API runs, has the same zero data retention (ZDR) eligibility as the feature that produced it. The applicable endpoint for ZDR is `/v1/messages`, with restrictions that apply to Covered Models. Claude Managed Agents isn't eligible for ZDR, so the spans from its sessions aren't either. The wiki needs two entries: eligible with the Covered Models restrictions for the single-ad feature that stays on `/v1/messages`, and not eligible for the rewrite feature once it moves.